# How to let a Claude Code cloud session reach your own domains

These steps apply to a Claude Code cloud environment, the configuration that a cloud session runs in. Organizations with the unified HIPAA configuration applied use a different, Owner-led procedure. For a shared environment, an Owner makes the edit from the **Cloud environments** page in admin settings.

**1. Select Limited.** Open the environment for editing and choose **Limited** in the **Network access** selector.

**2. List the domains.** Enter one domain per line in **Allowed domains**. A leading `*.` matches every subdomain.

```text
api.example.com
*.internal.example.com
registry.example.com
```

**3. Decide on the default allowlist.** The default allowlist covers package registries, GitHub, and cloud SDKs. While **Allow package managers** is checked, sessions reach those hosts in addition to your list. Clear the checkbox to exclude them. Be careful in a shared environment: clearing it can also drop MCP connectors, and checking it again may not bring them back.

**4. Decide whether you need the artifact host.** Sessions can read artifacts without `*.frame.claudeusercontent.com` in the list, because Claude Code then fetches artifact content through the session's connection to Anthropic. Two situations still call for the host:

* Sessions in this environment open another organization's public artifacts. Claude Code fetches those directly from the host, so add it to **Allowed domains**.
* You are setting up the local CLI or a self-hosted runner. Keep the host in that allowlist.